# Design note: streaming and routing in a browser use application

An application built on the Claude API's browser use tool (`browser_toolset_20260801`) owns the agent loop. Claude proposes calls to member tools, the toolset's individual operations, and the application's executor performs them in its browser and reports back. This note records three design choices for a version that streams responses and also declares custom tools.

**Execution starts after the turn finishes.** In a streamed response, a member's `input` is delivered whole in a single `input_json_delta`, not in fragments. A complete input does not mean the turn is over. One assistant turn can carry several `tool_use` blocks, known as a batch action, for instance `left_click`, `type` and `key` in sequence. The application collects the blocks, waits for the turn to end with `stop_reason` `tool_use`, and only then runs the batch.

**Routing uses two fields.** The handler table is keyed on the pair (`toolset_name`, `name`). A custom tool in the same request is allowed to share a name with a member. If the application had its own tool called `navigate`, a table keyed on `name` alone could not tell it from the browser member. The browser member's block carries `"toolset_name": "browser"`, which settles the question.

**The loop has no fixed number of rounds.** After each batch, Claude examines the returned page text, accessibility trees, screenshots or tab state. It may then request more member calls, in which case the application streams, waits, runs and answers again. When nothing further is needed, Claude replies to the user in text, and the application leaves the loop.